**Why one Claude account has different identifiers in two apps**

A developer running two OAuth apps on the sign-in with Claude beta will see two different identifiers when the same person signs in to both. Within a single app, the identifier stays stable. This per-app behavior is called pairwise, and the identifier is the ID token's `sub` claim. Storage for it should allow up to 255 ASCII characters and preserve case. The string is opaque, so the app shouldn't parse it.